**I wrote a lint rule that marks any Agent Platform Claude model ID containing `@` as deprecated. It flags our Haiku model. False positive?**

It is, if the model is Claude Haiku 4.5. Its ID on Claude Models on Google Cloud (Google managed) is `claude-haiku-4-5@20251001`, and it isn't marked deprecated. It is the single exception to your rule: every other listed model with an `@` date suffix (Claude Opus 4.5, Opus 4.1, Opus 4 and Sonnet 4) does carry the deprecated label.

Keep the suffix in your code and exempt that ID from the lint rule. The only other Haiku model listed for the offering is Claude Haiku 5.5, whose ID, `claude-haiku-5-5`, has no date.